**Q: My regular terminal SSH login to our legacy server is fine, but Claude Desktop won't connect for a remote session. The server only does Diffie-Hellman key exchange. I assumed any working SSH server would do?**

A working login from another client isn't enough. Claude Desktop refuses to connect to most servers that offer only `diffie-hellman-*` key exchanges, and your server fits that description.

For SSH remote sessions, the server has to offer the `ecdh-sha2-nistp521` key exchange. The requirement applies to the host where the session runs and also to any jump host that the connection passes through. Add `ecdh-sha2-nistp521` to the server's `KexAlgorithms` setting, reload the SSH server, and do the same on each jump host that lacks it.